`test-fixtures/corpus/threads/INC-2010.md` is a file in Anthropic's On-Call Kit repository (anthropics/oncall-kit), and its heading labels it a fictional test fixture. It takes the form of a short incident-channel thread dated 2026-06-22. After a `ci-flaky-test` alert fires, an invented responder, Priya Shah, scopes the failure rate by pipeline against the previous day:

```
sum(ci.test.failures) by (pipeline)
```

She then checks the releases feed and recent merges, reads one full failure log instead of only the summary, names a root cause (a flaky auth test, with a slow issuer sandbox), picks a fix (skip with expiry), and resolves once metrics are back to baseline.